Stopping a session's work item has the same memory effects as gracefully stopping the worker mid-session on a self-hosted Claude Managed Agents environment (beta). In both cases the worker uploads new and changed memory files and then removes the store directories. Deletions are the exception, because none are sent. A memory that the agent removed locally stays in the memory store unless an earlier sync had already deleted it there.